Step-by-step coaching delivered while a person cooks, for any recipe and in real time, is the job of an AI kitchen device described in an Anthropic customer case study. The device brings together a camera, thermal sensors and voice, and Claude powers it. Its maker is Gambit Robotics, and the case study is titled "Gambit Robotics builds a real-time sous-chef with Claude."